Planning a journey, getting through the travel day and tracking a trip are the three tasks for which an Indian Railways plugin adds skills to Claude. Each task has its own skill, named `plan-train-journey`, `travel-day` and `track-my-trip` respectively. The plugin that includes them is RailCore, which also connects Claude to the RailCore server.